**Channel setup came back with "the place was removed while this request ran; read it again and retry". What's a "place", and did my settings save?**

In Claude Tag API messages, "place" means a channel or workspace. That text is one of three messages for `slack_channel_set_up_settings_conflict`, which has status `409`. The other two are "the settings changed while this request ran; read them again and retry" and "the channel changed while this request ran".

All three mean that another change overlapped your setup request. The request stored no setting, apart from the reply mode exception. The overlapping change might have removed or replaced the channel, so don't rely on the returned channel ID. Send the setup request again if you still need it. The API is in beta, for Claude Enterprise organizations only.